Yesterday an agent that drafts real-estate listings ran much longer than usual on one property. The product manager wants to see what happened and what it cost, but she doesn't write code, and the engineer is reluctant to build a log dashboard for one question.

The Console session viewer for Claude Managed Agents (beta) answers this without code. Opening a session, which is a single run of the agent, shows its transcript, per-tool stats, cost and threads. She can read through the transcript, check the stats for each tool, and see the spend in one place.

The viewer also supports deep links to a specific event. When the engineer spots the step that went wrong, he can add this query to the session's viewer link, filling in the event's ID, and send it to her:

```
?event={event_id}
```